**`reload failed: <reason>` in Claude Code mods**

`reload failed: <reason>` reports that a change to a Claude Code mod didn't load, but it doesn't say whether the mod's last working version survived. To check, run `/plugin` at the Claude Code prompt and read the `mods active` line, widening the terminal if names are cut off. A line that names the mod means its last working version is still loaded. If the mod is absent from it, or no such line appears, no version is loaded.